**Compaction block came back with null content**

*Messages API, Python SDK, `tools` defined, `compact_20260112` enabled. Got a `compaction` block but no summary in it. Bug on my side?*

This matches a known limitation of threshold compaction (beta), which automatically summarizes older context at a token threshold. When a request includes `tools`, the request's model, such as Claude Opus 5.6, occasionally calls a tool during the internal summarization step instead of writing the summary. The response then carries a `compaction` block with `content: null`. Check for that before replacing your history:

```python
compaction_block = next(
    (block for block in response.content if block.type == "compaction"), None
)
has_summary = compaction_block is not None and compaction_block.content is not None
```

If there is no summary, continue with the full history. For prevention, set the compaction `instructions` to a prompt that tells the model not to call tools.